**Q: Our NetSuite account is heavily customized, and I'm worried a field the plugin expects won't exist under that name. Does the whole consolidation run crash?**

It should not. The data-consolidate skill in the Claude for Manufacturing plugin tells Claude never to hard-fail on a missing custom field. Its stated reason matches your situation: customers configure NetSuite heavily, and field names vary from one account to another. When a field is not there during the connector pull, Claude falls back, carries on with the run, and reports what could not be read, so you can see which fields were missed.